**Walkthrough: one session with a scholarship-essay assistant on Claude Opus 5.6**

This assistant calls the Claude API, and its limits are strict because application forms reject long text. Claude Opus 5.6 can slightly overshoot a word or character limit, so the system prompt includes the text below. An application with loose limits should leave it out.

```text
When you're given a maximum word or character count, by the user or in these instructions, aim for about 70% of it, because your replies come out longer than you estimate. When you edit the user's own text or write a piece for a form or application, stay just under the limit instead. A limit given with one request covers only that reply, and one set for the whole conversation holds for later replies until the user asks for something longer. Go over a limit rather than leave out safety information.
```

**Turn 1.** The student says, "Keep all your advice under 100 words." The limit covers the whole conversation, so the target is about 70 words per reply until the student requests more length.

**Turn 2.** The student pastes an essay and wants it edited to fit a 500-word form field. The 70% target gives way here, and the model should land just under 500. That figure came with one request, so it governs only this reply.

**Expected results.** Anthropic's testing saw nearly every reply fit, with most about 20 percent below the limit. Claude Opus 5.6 can still exceed a limit to include safety information.

**One deletion.** The developer's earlier prompt told the model to drop grammar for brevity. Outdated style rules like that should be removed when Claude Opus 5.6's writing is hard to follow. In Anthropic's testing, the model's prose was more natural and more readable without them.